# Decision Guide: Which TestDino Release Tool Fits the Request?

The testdino-releases skill in the TestDino plugin (GitHub repository anthropics/claude-plugins-community) tells Claude which tool to use for work on the releases of a TestDino project. The skill names four good requests, and each can be matched to a tool by asking what the user has and what the user wants.

**Does the user need to find releases?** A request such as "list releases in a project" calls for `list_releases`. The skill assigns that tool to discovery, filtering and release lookup.

**Does the user already have one release in mind?** A request such as "show details for release MS-12" calls for `get_release`. The skill gives two conditions for it, and either is enough: the user holds a specific `releaseId` (the identifier of a release), or the user needs full release details.

**Does the user want to change something?** Release changes go through `create_release` or `update_release`. The request "create a sprint or iteration release" adds a release and fits `create_release`. The request "update release dates or status" alters an existing one and fits `update_release`.

Two parameter details from the skill are worth checking before such a call. If the call includes `linkedIssues`, the value must be a JSON array, and this requirement covers both create and update operations. If the call includes `type`, the display form and the canonical form are both accepted, though the skill says that canonical lowercase values are the safest to send.